The code-reviewer subagent is Anthropic's example of a subagent, a specialized assistant with its own tool permissions, in the guide "Skills explained" (March 5, 2026). It has access to the `Read`, `Grep` and `Glob` tools but not to `Write` or `Edit`. In the example, when the user modifies code, Claude automatically delegates to this subagent for quality and security review without risking unintended code changes.